`response.ToParam()` turns Claude's earlier reply into a history entry in the Anthropic Go SDK. In an Agent Skills follow-up on the same container, it sits between the original user message and the new one. The follow-up also repeats the same `Skills` and code execution tool, and sets `OfContainers.ID` to the previous container id when the response has one.

```go
next := anthropic.MessageNewParams{
    Model:     "claude-opus-5-6",
    MaxTokens: 16000,
    Container: anthropic.MessageCreateParamsContainerUnion{
        OfContainers: &anthropic.ContainerParams{Skills: skills},
    },
    Tools: []anthropic.ToolUnionParam{
        {OfCodeExecutionTool20260521: &anthropic.CodeExecutionTool20260521Param{}},
    },
    Messages: []anthropic.MessageParam{
        anthropic.NewUserMessage(anthropic.NewTextBlock("Create a 3-slide presentation on X")),
        response.ToParam(),
        anthropic.NewUserMessage(anthropic.NewTextBlock("Add a fourth slide")),
    },
}
if response.Container.ID != "" {
    next.Container.OfContainers.ID = anthropic.String(response.Container.ID)
}
```